Two options stare back at Sunil from an architecture ticket. His hotel group's concierge bot will reach Claude through Google Cloud, and the ticket asks him to pick between the Anthropic managed and the Google managed form of Claude Models on Google Cloud. The front desk has one firm request: guests should see the house-rules sentence behind answers about checkout times or pets.

That request maps to citations, the feature with which Claude returns the exact passages of a supplied document that back each claim. It does not settle the ticket, because both forms support it. Claude Models on Google Cloud (Anthropic managed) and Claude Models on Google Cloud (Google managed) each offer citations through the Messages API, for all models.

On either one, the bot sends the house rules as a `document` content block whose `citations` field has `enabled` set to true.